Five automatic checks are listed for the financial models in one custom Claude skill. Two address the financial statements: balancing the balance sheet and reconciling cash flow. A third resolves circular references. The last two relate to the skill's analyses, checking sensitivity bounds and statistically validating the results of Monte Carlo simulation. According to its `SKILL.md`, the `creating-financial-models` skill in Anthropic's claude-cookbooks repository has its model perform all five automatically.